**Will replacing `between_tools` thinking cost me my fallback credit?**

*Claude Sonnet 5.5 refused a request with this setting, and I planned to switch to another thinking type for Sonnet 5:*

```json
"thinking": {"type": "between_tools"}
```

Switching types loses the credit. That setting has to change, since Claude Sonnet 5.5 is the only model that accepts it, and you have two ways to change it: omit `thinking`, or set a type that the fallback model accepts. A fallback credit token survives the omission only. Even then there is a condition: the refused request must have sent the `server-side-fallback-2026-07-01` beta. To preserve the credit, send that beta on the original request and leave `thinking` out of the retry.